A museum's app team has ended up with assistants called "Tour Guide", "Tour Guide 2" and "Tour Guide final", having made a fresh one for every prompt improvement. Now they also need a helper for the gift shop and wonder whether to repurpose one of the guides.

Claude Managed Agents separates these cases. An agent is a stored, versioned object defining a persona and its capabilities. When it is conceptually the same agent with tweaked behavior, such as a better prompt or an extra tool, update it with `POST /v1/agents/{id}`, which records the change as a new version. For a different persona or purpose, create a new agent with `POST /v1/agents`.

The rule of thumb is the `name`: if it would stay the same, update. The improved tour guide is an update, and the gift-shop helper is a new agent.